**Inside the sandbox or outside it?**

When a Claude Managed Agents (beta) agent saves a file or issues a bash command, that call happens within the session's sandbox, as other tool calls do. Searching the web and fetching a page happen outside the sandbox. One catch: with `limited` networking, both web tools remain subject to the `allowed_hosts` list, and they return nothing when no hosts are listed, so add the hosts the agent needs. How the sandbox gets built, networking included, is decided by the environment configuration, which the Python SDK creates with `client.beta.environments.create`.